`reading_basis` is a field on every `specs` entry of the intake form contract in the claude-for-manufacturing plugin, the form that the `customer-inquiry-intake` skill emits and `quote-build` consumes. It records how a tolerance got onto the form and takes one of four values. `printed_callout` means the value is printed against the feature on the drawing. `general_note` means the drawing's general tolerance note was applied to this feature. `from_text` means it was stated in the RFQ (request for quote) text or a written spec, not on a drawing. `unreadable_flagged` means it is present but not legible.